**Billing when a fallback model takes over**

*If Claude Fable 5.2 starts answering, declines partway, and my fallback model finishes the job, is the declined part free? And whose prices apply to the second run?*

The declined part is not free. With server-side refusal fallbacks, the beta `fallbacks` parameter of the Claude Messages API, a decline that happens mid-stream is billed at normal rates. The rescue, meaning the re-run of your request on the fallback model, is charged at that fallback model's own rates.

For example, with `claude-fable-5-2` as the main model and `"fallbacks": [{"model": "claude-opus-4-8"}]`, you pay normal rates for the interrupted attempt and Opus 4.8 rates for the rescue. For a decline that comes before any output, see [How refusals are billed](https://platform.claude.com/docs/en/build-with-claude/refusals-and-fallback#how-refusals-are-billed).